**For scheduled callbacks on Android, is it really just init and show the UI, with no listener and no login?**

In the Zoom plugin's Android Contact Center examples (anthropics/knowledge-work-plugins), yes. The scheduled callback pattern obtains its service from `ZoomCCInterface.getZoomCCScheduledCallbackService()`, initializes it with a `ZoomCCItem` that carries an `apiKey`, and calls `fetchUI()`. It adds no listener and never calls `login()`. This is the whole pattern:

```kotlin
val service = ZoomCCInterface.getZoomCCScheduledCallbackService()
service.init(
    ZoomCCItem(
        apiKey = callbackApiKey,
        sdkType = ZoomCCIInterfaceType.SCHEDULED_CALLBACK,
        serverType = CCServerType.CCServerWWW
    )
)
service.fetchUI()
```

By comparison, the plugin's chat pattern adds a listener and logs in, and its video pattern adds a listener.